On many teams, the knowledge of how a codebase works sits in people's heads and on wikis. Claude Code addresses this by having the team move that knowledge into a file the agent reads when every session begins. Everyone on the team contributes to keeping it current, and each mistake is an occasion to iterate on it. The file that serves this purpose is CLAUDE.md.